**Q: A passage reading "it was discontinued that spring" is useless in my index, since nothing says what "it" is. Do I have to annotate every chunk by hand?**

No. Voyage AI's `voyage-context-4` is a contextualized chunk embedding model: it produces a vector per chunk that captures the full document's context without manual metadata augmentation. It is optimized for general-purpose and multilingual retrieval quality, and `voyage-context-3` is its previous generation. Call either one with `contextualized_embed()` instead of `embed()`.

The input limit depends on one setting. With `enable_auto_chunking` set to `true`, the limit is 120,000 tokens. Otherwise, all inputs together can't exceed 32,000 tokens. Voyage AI by MongoDB is an outside provider, since Anthropic offers no embedding model.